The Claude model available through the API differs from a pretrained model because it has been enhanced through fine-tuning and RLHF to act as a helpful assistant. A pretrained model, by contrast, is not inherently good at following instructions or being helpful. The evaluation output of the Claude Cookbook's "Retrieval augmented generation" guide drew this distinction as of July 2, 2024.